When the need is sample code for Claude that can be replicated, or an implementation to reproduce, the place to go is https://platform.claude.com/cookbook. That address, the `/cookbook` path on platform.claude.com, leads to a collection of code samples and implementations. Anthropic calls this Claude Platform learning resource the Claude Cookbook.